# How the Anthropic C# SDK Organizes Its Types

Anthropic publishes an official SDK for calling the Claude API from C#. Its feature set covers tool use through the Messages API, integration with the Microsoft.Extensions.AI `IChatClient` interface including function invocation, and Managed Agents, which is in beta.

A namespace is the named group that a C# file imports with a `using` directive, and the SDK sorts its types into several of them. The starting point is the root namespace, `Anthropic`. It contains `AnthropicClient` together with the top-level options.

Types that describe ordinary, non-beta requests and responses sit in `Anthropic.Models.Messages`:

- Request setup: `MessageCreateParams`, `Model` and `Speed`
- Conversation turns: `UserMessageParam` and `AssistantMessageParam`
- Content: `ContentBlock`, `TextBlock`, `ToolUseBlock` and `ToolResultBlockParam`
- Tool definitions: the classes whose names match `Tool*`

A file that creates the client and makes non-beta message calls therefore begins with two imports:

```csharp
using Anthropic;
using Anthropic.Models.Messages;
```

The SDK exposes two paths for sending messages, and each has its own family of types. Methods reached through `client.Messages.*` work with the non-beta types listed above. Methods reached through `client.Beta.Messages.*` work with a parallel family in `Anthropic.Models.Beta.Messages`. The path that a call site uses determines which of the two namespaces its request and response types come from.